**Claude Code's /code-review gave me a list of findings. I assume I should fix every one before I commit?**

No. Sort each finding from `/code-review` into one of three piles:

1. **Fix now.** The problem is real, it matters, and it must be fixed.
2. **Ask why.** You can't quite verify the finding, or it seems off. A reviewer reading changes cold can miss things too, so have Claude check again before you act on it.
3. **Leave it.** The problem is real but small or inconsequential. These can often be batched into a group of fixes for one future session.

Only the first pile calls for an immediate fix. The reviewer edits nothing unless you ask, so the sorting is your decision.